**Internal help desk reply: three gaps in today's Claude spending report**

> *Ticket:* Our team ran code execution heavily this morning and several of us use Claude Code. The report shows nothing for today, no code execution anywhere, and no names. Is it broken?

Hello, and thanks for the details. The report is built on the legacy Usage and Cost API for our Claude Console organization, and each gap has an explanation.

**Nothing for today.** The API hands back a time bucket, meaning a fixed reporting interval, only when that interval is over. Cost data is daily, so today's figures appear after the UTC day ends, not your local day. Even then the most recent day can be incomplete, so treat it as provisional. Usage queries behave similarly and skip the UTC minute, hour or day in progress.

**No code execution.** The table you opened comes from the usage endpoint, `/v1/organizations/usage_report/messages`, which does not include code execution. Those charges are in `/v1/organizations/cost_report`. Request it with `group_by[]=description` and find the costs whose description is `Code Execution Usage`.

**No names.** Per-user Claude Code figures come from two other APIs:

1. The Usage and Cost Analytics API, currently in beta. Calling its cost endpoint with `products[]=claude_code&group_by[]=actor` returns Claude Code cost for each user. Group by `api_key_id` instead if you want cost for each API key.
2. The Claude Code Analytics API, which supplies estimated costs and productivity metrics per user.

Tell us whether you need the breakdown by person or by key, and we will add it.